A chief of staff is drafting talking points for her boss, who wants employees to take AI seriously and also wants to know what to do personally beyond giving a speech.

Canto CEO Wain Kellum describes both a message and a routine in Anthropic's customer story on Canto's adoption of Claude. The message: "As CEO, I made it one of my key themes that everyone's job description has changed, and that if we didn't each evolve, we wouldn't be competitive in the workforce of the future."

The routine began with usage. When people showed high usage, Kellum scheduled time with them to hear what they were doing, and together they tried to articulate the specific benefit of what they had built. Wins with a great ROI (return on investment) or a better outcome were showcased and celebrated company-wide.